To trim his payloads, a developer of a desktop assistant wants to tuck the app's identity inside the list of features it supports, sending one object instead of two.

In the Model Context Protocol (MCP) design of SEP-2575 (created 2025-06-18), these are separate fields with different purposes. `clientInfo`, of type `Implementation`, serves identity and UI. `clientCapabilities`, of type `ClientCapabilities`, serves feature negotiation. The SEP acknowledged that a single field for all client metadata would reduce overhead in a per-request model, and it listed three options as an open question: fold `clientInfo` into `ClientCapabilities`, keep it as a separate per-request `_meta` field, or use another mechanism, such as sending it only via `subscriptions/listen`.

He should keep the two apart. A later change, PR #3002, treated `io.modelcontextprotocol/clientInfo` as optional request metadata; the current specification has the authoritative rule.